**I answered one of two pending tool calls, got a `session.error`, and then saw `requires_action` again. Did my scripts die?**

They are still open, provided the error was an `exhausted` one from outside a model request: a `session.error` event whose `retry_status` has the type `exhausted`. In Claude Managed Agents (beta) with async tools, the agent makes its tool calls from scripts, and this error can come just as the server starts running a thread again.

When the thread was at `requires_action` and some call still waits on you, as your second call does, the idle event that follows has `requires_action` again. The server leaves the scripts open. Had you answered the last waiting call, the same error would have produced `retries_exhausted` instead.